Artifact visibility is a setup requirement of the eval hill-climbing workflow in the claude-api skill, the loop that improves a Claude-powered app by running an eval, reading failures, changing something and running again. When the evaluated flow consumes or produces visual or structured artifacts, a human reviewing a case should be able to see them, not only a filename. This covers input images or PDFs, computer-use screenshots, generated HTML, SVG or plots, and files the model wrote. The full report viewer renders them in its Transcripts tab through prebuilt slots, and the eval runner only has to fill those slots.